A solutions architect is advising a travel-goods shop that wants a shopping assistant. The shop's application sends a customer's message, waits until the assistant is completely done, and only then shows the reply and any product displays. The team's other tooling is already built around the Claude Agent SDK's loop. The architect has to pick a way to run the assistant.

In Anthropic's `anthropics/commerce-agents` repository, the shopping agent runs on the Messages API, the Claude Agent SDK or Managed Agents. The README of the Agent SDK runtime, the package `shopping_agent_sdk`, gives the rule for picking it: "Choose it when your host consumes a finished turn and the SDK's loop is what you build on." The host is the application that embeds the agent. Both conditions describe this shop, so the architect recommends `shopping_agent_sdk`.